**The Folder Plugin: What It Contains and Where Use Begins**

Folder is a plugin listed in the Claude Marketplace on claude.com. Its listing sums up the purpose in one sentence: "Find, read, save and edit files in your Folder folders." The listing carries an "Add to Claude" button.

Seven items come with the plugin. One is the Folder connector, which connects to `mcp.folder.dev`. The other six are skills, each covering one area of work with Folder and stating which requests it is meant for. Their names are folder-artifacts, folder-files, folder-onboarding, folder-selling, folder-sharing and folder-websites.

Two of the six deal with the basics. The first, folder-onboarding, is about getting started. It covers which folders the connection reaches, reading versus changing, how to connect again, guest folders, the apps, and undo. It is intended for the moment a person first uses Folder through the plugin, and for questions about what Folder can reach.

The second, folder-files, handles the everyday work named in the plugin's one-line description: finding, reading, saving and editing files in Folder. Its coverage goes further in two directions. A file can be brought in from a link or from the computer, and a file's history can be viewed and a version put back. The skill is meant for when a person asks about one of their files or asks to save one.

A question such as "which of my folders can you see?" therefore matches folder-onboarding, while "show me the earlier versions of this file" matches folder-files.